Slack has returned fresh tokens for an MCP OAuth credential that already sits in a Claude Managed Agents vault. The stored credential is changed where it is, under its existing ID. A Go program can send only the three values that moved: the access token, the expiry and the refresh token. The server URL, token endpoint and client ID can be left out of the request. The beta method is `client.Beta.Vaults.Credentials.Update`.

```go
rotated := &anthropic.BetaManagedAgentsMCPOAuthUpdateParams{
    AccessToken: anthropic.String("xoxp-new-..."),
    ExpiresAt:   anthropic.Time(time.Date(2026, time.May, 15, 0, 0, 0, 0, time.UTC)),
    Refresh: anthropic.BetaManagedAgentsMCPOAuthRefreshUpdateParams{
        RefreshToken: anthropic.String("xoxe-1-new-..."),
    },
}
_, err = client.Beta.Vaults.Credentials.Update(ctx, credential.ID, anthropic.BetaVaultCredentialUpdateParams{
    VaultID: vault.ID,
    Auth:    anthropic.BetaVaultCredentialUpdateParamsAuthUnion{OfMCPOAuth: rotated},
})
```